**`for` and `async for` over Claude API list methods (Anthropic Python SDK)**

`for` applied to a list call in the Anthropic Python SDK yields items from every page. List methods in the Claude API are paginated, and the SDK fetches more pages as the loop needs them. With the async client, `async for` does the same job.

```python
from anthropic import Anthropic

client = Anthropic()

all_batches = []
for batch in client.messages.batches.list(limit=20):
    all_batches.append(batch)
print(all_batches)
```

The async form of the loop line is `async for batch in client.messages.batches.list(limit=20):`.